**Accepting cross-session messages across your Claude Code sessions at once**

When you want a `claude -p` worker to receive messages from other Claude Code sessions without supervision, and you're content for your remaining sessions to get the same value, a user-level setting does the job. Be aware that a project which sets `hold` or `refuse` keeps that behavior, because the user-level value can't override it. The setting is `crossSessionInbound`, written as `accept` in your `~/.claude/settings.json`:

```json
{
  "crossSessionInbound": "accept"
}
```